**`ResultMessage.session_id`**

`ResultMessage.session_id` holds the ID of a Claude Agent SDK session in both the Python and TypeScript SDKs. Every interaction creates or continues a session, and this ID is what you capture to resume it later. The init `SystemMessage` also exposes it: as a direct field in TypeScript, and nested inside `SystemMessage.data` in Python. Python's `ClaudeSDKClient` handles session IDs automatically across multiple calls.

```python
from claude_agent_sdk import ResultMessage

def get_session_id(message: ResultMessage):
    return message.session_id
```